**Who is speaking: `role: "user"` and `role: "system"` in `messages`**

`role` on a Claude Messages API message decides whose voice Claude attributes the text to. With `"user"`, the content is treated as the end user's. With `"system"`, it is treated as coming from the operator, meaning the developer who runs the application. On models that accept `system` entries in `messages`, such as Claude Opus 5.6, instructions in user turns are still followed. The roles differ in rank: if an operator instruction and an end-user instruction conflict, the `system` one takes precedence.